Tomás administers Claude for a retail company and has a dozen service tokens that self-hosted Claude Code sessions need. He has to decide where each one lives.

The self-hosted Agent Proxy (public beta, needs Claude Tag), which runs in his network and adds credentials to allowed requests, draws from three places:

- **Its secrets file**, a YAML file on the proxy's machine. A credential in claude.ai names an entry in it with a secret reference.
- **Its own cloud identity** on AWS or Google Cloud, meaning the identity of the machine or pod it runs on.
- **The organization's settings**, where he saves credentials in a bundle (a named set of access) under **Organization settings > Claude Tag**.

Anthropic stores a secret when Tomás saves the secret itself, or signs in to a service with OAuth, in the organization's settings.